# Comparison: new and existing MCP servers in the claude-ai-mcp draft announcement

A draft file in the GitHub repository anthropics/claude-ai-mcp, `drafts/announcement-sse-deprecation.md`, gives different advice to two groups of people who connect MCP (Model Context Protocol) servers to Claude.ai. One group is starting a new server. The other already operates a server over SSE, which stands for Server-Sent Events. The file carries the title "Streamable HTTP recommended for new MCP servers", the type Deprecation and the status "Draft - needs comms review".

| | New servers | Existing SSE servers |
|---|---|---|
| Wording of the action item | "Use Streamable HTTP transport" | "Consider migrating to Streamable HTTP" |
| Strength | Direct instruction | Suggestion to weigh |
| Transport pointed to | Streamable HTTP | Streamable HTTP |

The two action items point to the same transport and differ in force. For new work, the draft's summary is explicit: "We recommend that all new MCP servers use Streamable HTTP transport instead of SSE (Server-Sent Events)." For servers already on SSE, the verb is "consider", which leaves the decision to the operator.

Both items sit alongside one statement about the product's direction. Claude.ai's MCP integration, the draft says, is optimizing for Streamable HTTP as its primary transport. A new server built on Streamable HTTP starts on that transport, and an existing SSE server would reach it by migrating.